**32kHz: playing and converting Zoom PCM audio**

Zoom uses a 32kHz sample rate, according to the Zoom plugin's guide to the Meeting SDK for Linux, so a raw PCM capture is opened with `-ar 32000`. Its samples are signed 16-bit little-endian, which ffmpeg and ffplay accept as `-f s16le`. Mono audio takes `-ac 1`, while stereo would take `-ac 2`. Putting these together produces a WAV file with ffmpeg or direct playback with ffplay:

```bash
ffmpeg -f s16le -ar 32000 -ac 1 -i audio.pcm output.wav
ffplay -f s16le -ar 32000 -ac 1 audio.pcm
```